**What kind of key do I need to remove a Plugin's installation setting via the Claude API? I'm setting up credentials for an automation job and want to grant the right permission.**

Give the job an Admin API key that carries the `write:plugins` scope. That is the credential accepted by the Remove Plugin Installation Setting endpoint, which deletes an organization-owned Plugin's setting for the organization or for one RBAC Group. The key travels as a bearer token:

```bash
curl https://api.anthropic.com/v1/organizations/plugins/$PLUGIN_ID/installation_settings/$TARGET \
    -X DELETE \
    -H 'anthropic-version: 2026-10-21' \
    -H "Authorization: Bearer $ANTHROPIC_API_KEY"
```

The organization has to qualify as well. The Plugins API serves Claude Enterprise organizations only, and it is unavailable to Claude Platform (Claude Console) organizations and to organizations with HIPAA readiness enabled.